**I've been burned before by evals that quietly test a rewritten copy of the code. I assume the content moderation cookbook in anthropics/claude-cookbooks has its own separate implementation for evaluation too?**

No, it shares its modules with the guide. The evaluation for "Content policy enforcement with Claude" (the cookbook in `capabilities/content_moderation`) uses `engine.py` and `pipeline.py` from the cookbook folder, and those two files are the same modules that the cookbook's guide imports. When the evaluation runs the full pipeline over the labeled samples and compares each decision to its expected label, it is exercising the `engine.py` and `pipeline.py` that the guide relies on.